User events in the WebSockets event reference of the Zoom plugin for Claude number five. `user.created` is triggered when a new user is added to the account, `user.updated` when user details are changed, `user.deleted` when a user is removed from the account, `user.deactivated` when a user is deactivated, and `user.activated` when a user is activated.